Surfacing Zoom's own explanation of a failed request takes a short check after the `fetch` call: test `response.ok`, and if it is false, read the JSON body and place its `message` field in a thrown Error.

```javascript
if (!response.ok) {
  const error = await response.json();
  throw new Error(`Failed to get meeting: ${error.message}`);
}
```

This snippet is from `getMeeting` in the rest-api skill of the Zoom plugin for Claude. Its sibling helpers `createMeeting` and `updateMeeting` repeat the pattern with the prefixes "Failed to create meeting:" and "Failed to update meeting:".